**`take_finished(limit)` with a limit of 0**

`take_finished(seconds)` waits up to the given time for a background call to finish and returns the final results that are ready. Anthropic's Python example for Claude async tools calls it for every Messages API response that contains tool calls, not just for held `wait` calls. With `limit` at 0 there is no pause, but completed work is still collected. Those late results follow the first results inside one `user` message.

```python
late_results = take_finished(limit)
```

```python
add_results([*first_results, *late_results])
```